Each time a support agent opens the refunds workflow, Oluwaseun's help desk tool downloads the same reference document again. He considers saving copies for a day but worries about showing outdated instructions.

SEP-2640, the MCP Skills Extension proposal (created 2026-04-23, status Final), says that hosts like his tool SHOULD cache the skill files they retrieve, and it offers a cheap freshness check. A skill's entry lists each file in `resources` with a SHA-256 digest. A cached file whose digest matches the current entry can be served without fetching it again, and one whose digest does not match must be fetched again. The cache holds only what was actually retrieved, since hosts must not fetch files ahead of need. One caution applies: a cached copy is only as trustworthy as the host's certainty that its bytes have not changed since they were verified.